A museum's agent drafts exhibit labels and audio-tour scripts, leaving them scattered across subfolders. The curator wants everything in `/data/exhibits`, a shared folder that lies outside the directory where the agent works.

With self-hosted sandboxes in Claude Managed Agents (beta), you gather final deliverables by writing a directory's full path into the agent's system prompt. The directory has to be one that the worker's file tools can write to, which leaves two choices.

The first is a location inside the working directory, such as `/workspace/outputs` when the working directory is `/workspace`. The second is any other location, available with an SDK worker only: add the directory to `allowed_roots` (TypeScript: `allowedRoots`; Go: `AllowedRoots`).

If the museum runs an SDK worker, it adds `/data/exhibits` to `allowed_roots` and names that path in the prompt. If it runs the `ant` CLI worker, it picks a folder within the working directory.